**What a user sees when a connector tool needs sign-in**

A person adds a connector to Claude and starts working, and its public tools respond with no sign-in prompt. Later they ask for something tied to their account. Claude calls the protected tool, the MCP server refuses, and a prompt appears right in the conversation. One click opens a popup for signing in to the service; afterward Claude repeats the refused call by itself using the new token, keeping all context. That prompt is the **Connect** card of lazy authentication. It is skipped where the organization has set up Enterprise Managed Auth for that connector.